**The trust boundary of an MCP tunnel: Cloudflare, Anthropic and you**

Three parties touch the traffic of an MCP tunnel, the research preview that links a Claude Platform workspace to private MCP servers.

Cloudflare supplies the outbound transport and acts as a subprocessor for the research preview. MCP request and response payloads are unreadable to it. It does receive four kinds of connection metadata:

1. the egress IP address of the host that runs cloudflared, Cloudflare's tunnel connector
2. a cloudflared host fingerprint
3. the timing and byte-volume of connections
4. the `*.tunnel.anthropic.com` subdomain assigned to your tunnel

Anthropic's agreement with Cloudflare restricts what Cloudflare may do with this telemetry.

Anthropic takes on three duties. It handles tunnel access control, it validates your CA certificate before connecting to your proxy (the routing component inside your network), and it ensures that Claude sends requests only to tunnels owned by your organization.

Your organization holds the remaining duties. It manages the server certificate and renews it before it expires. It limits network access for the proxy and the MCP servers, configures OAuth on each server, and follows the deployment guidance. It is also accountable for all content and traffic passing through the tunnel, including compliance with applicable third-party acceptable-use policies, Cloudflare's among them.

Payload confidentiality depends on two secrets that you secure: the tunnel token and the TLS private keys. An attacker who has the token and also one of those keys could impersonate the proxy and read MCP request payloads, which is why both are high-value secrets. An organization that suspects a breach is responsible for notifying Anthropic.